Not every session setting in Claude Managed Agents (beta) can be adjusted once a run is under way. Tools and MCP servers can: `sessions.update()` changes `tools` or `mcp_servers` on one running session without touching the agent object. Vaults cannot, so a developer has to decide which ones a session needs before calling `sessions.create()`. The field with this restriction is `vault_ids`, which attaches at session creation only.